An administrator at a marketing agency wants to keep staff from using one service inside Claude Code. Several claude.ai connectors point at the same address, and she listed one of them by name in a deny list. After an upgrade, the others are visible again.

The list is `deniedMcpServers`, which blocks MCP servers, the connections that give Claude Code outside tools. Claude Code 2.1.330 changed how its name entries work: an entry that names a claude.ai connector now hides only that connector, and other connectors at the same URL are left alone.

If she only meant to hide the one connector, the name entry does that. To block every connector at that address, she has to deny the exact URL in `deniedMcpServers`.